**Streaming a Managed Agents thread from the shell with AWS credentials**

Someone holding an AWS access key ID, secret access key and session token can follow a Claude Managed Agents (beta) thread on Amazon Bedrock from a terminal. The request goes to the regional host `bedrock.$AWS_REGION.amazonaws.com` and is authenticated with an AWS SigV4 signature using the provider string `aws:amz:$AWS_REGION:bedrock`:

```bash
curl https://bedrock.$AWS_REGION.amazonaws.com/anthropic/v1/sessions/$SESSION_ID/threads/$THREAD_ID/stream \
    -H 'anthropic-version: 2026-10-21' \
    -H 'anthropic-beta: managed-agents-2026-04-01' \
    --aws-sigv4 "aws:amz:$AWS_REGION:bedrock" \
    --user "$AWS_ACCESS_KEY_ID:$AWS_SECRET_ACCESS_KEY" \
    -H "x-amz-security-token: $AWS_SESSION_TOKEN"
```

This command invokes the endpoint named Stream Session Thread Events.